Higher effort on Claude Fable 5 has a benefit and a side effect. Effort is the setting that balances intelligence, latency, and cost, and raising it often yields excellent verification behavior, sophisticated reasoning, and the most rigorous output. On routine work, though, the same higher setting can lead Claude Fable 5 to gather context and deliberate further than the task requires.